**REVIEW.md location and discovery**

REVIEW.md holds review-specific rules for Code Review for Claude Code, the feature on Team and Enterprise plans that analyzes GitHub pull requests. The file belongs in the repository root. Claude auto-discovers it in that location, so no configuration is needed. The rules that it contains are additive, applied on top of the default checks for correctness bugs.